**Q: I verify the issuer on each Managed Agents grant and planned to allowlist agents by `nickname`, since names like "Ticket triage" are readable. Any problem?**

Yes: don't use `nickname` for authorization. In a workload authorization grant, the beta JWT that identifies an agent in Claude Managed Agents, the agent's identity is the combination of `iss` (the customer's issuer URL) and `sub`.

You are right to want more than the issuer check. Verifying only the issuer lets every agent in that customer's organization get access. Apply the customer's policy to the calling agent, and where access should be tighter, restrict it with the `workspace` or `agent_id` claim. Build your allowlist on those values.